Making data accessible to everyone at Brex, not only SQL experts, was the goal of the Data & Analytics team led by Sumeet Marwaha. Their answer, described by Anthropic in October 2025, lets an employee such as a sales manager type a question in ordinary text; the system then translates it, executes the query and returns a summary of the results. Running on Anthropic's Claude Code together with MCP servers, this text-to-SQL interface is called Brex Explorer.